Keeping the human review load sustainable, and letting people retain the skills that matter to them, is the reason some teams limit the amount of work their AI agents do in a day. A different approach dedicates an agent entirely to one job: choosing how to batch communication and raising only the most important of it to human teammates. Anthropic mentions both practices in the article "Building effective human-agent teams," dated June 24, 2026.